**Q: My MCP tools now return `structuredContent`, and sending the same data again as a JSON string feels redundant. I assume I can delete the text block from `content`?**

No, keep it. The tool-design reference of the `build-mcp-server` skill, which ships in the `mcp-server-dev` plugin of anthropics/claude-plugins-official, says: "Always include the text fallback — not all hosts read `structuredContent` yet." The `structuredContent` field is the MCP spec's typed output, paired with an `outputSchema` so that clients can validate it, while the text block in `content` is there for backward compatibility with hosts that don't yet read the typed field. The handler in the reference's example returns both:

```typescript
return {
  content: [{ type: "text", text: JSON.stringify(data) }],  // backward compat
  structuredContent: data,                                    // typed output
};
```